**Remove Slack Channel: 404 and 400 responses**

```
DELETE /v1/organizations/claude_tag/slack_channels/{id}
```

Remove Slack Channel, in the beta Claude Tag API, retires the channel's identifier as soon as the request returns. From that point the identifier gives 404, which is also what a second removal of the same channel receives. Two kinds of target get 400 instead: a group direct message, and a channel holding configuration that the Claude Tag API does not manage.